**Choosing between a model-triggered and an SDK-triggered mechanism**

Guardrails, logging, blocking and context injection need to happen automatically, without the model deciding or even knowing. In the Claude Agent SDK for Python that job belongs to a hook, a callback the SDK runs on lifecycle events like prompt submission or the moment before a tool executes. A capability that the agent should use at its own discretion calls for the opposite: something listed where the model can see it and invoked mid-turn by the model's choice. That mechanism is a tool.